# Questions and Answers: Strategy, Portfolios and Context in Craft.io for Claude

**What does Craft.io give Claude to work from?**
According to its Claude marketplace listing, the Craft.io product management platform supplies Claude with context about a product that is both persistent and structured. That context consists of work items, customer feedback and strategic OKRs, meaning objectives and key results.

**Why does the listing say this context matters?**
The aim it states is that Claude can reason about the product at every level between high-level strategy and granular execution, and can do so across every conversation.

**Which capability handles the strategic end of that range?**
The capability called strategy does. It aligns tactical work with high-level strategy, and it does this by managing four kinds of thing: portfolios, initiatives, objectives and key results. The last two make up the OKRs that form part of Claude's product context.

**Are there tools named for portfolios?**
Yes. The Craft.io MCP (Model Context Protocol) server's portfolio tools include `get_portfolio_item`, `get_portfolio_fields` and `get_portfolio_terminology`.

**And for workspaces?**
The workspace tools include `get_workspace_terminology` and `get_workspace_custom_fields`.

**How do the portfolio and workspace tool names differ?**
Each group has its own terminology tool, and all five names start with `get_`. The field tools are worded differently: the portfolio one is `get_portfolio_fields`, while the workspace one adds the word "custom" as `get_workspace_custom_fields`. Among these five, only the portfolio group has a tool whose name ends in `_item`.